**To avoid double-booking, Numbers Game must keep its own copy of each client's Square orders and payments, surely?**

Not according to its listing in the Claude marketplace. The listing for Numbers Game – Square (NumbersGame MCP Square) says that Numbers Game does not store Square customers, orders or payments. That data is read when the user asks and is passed to Claude. What Numbers Game says it keeps is limited to two things: the accounting firm's setup and a record of what was booked. The record of bookings is what ensures that nothing is booked twice into a client's QuickBooks Online or Xero books.